**Claude Code hook events with no matcher support**

`UserPromptSubmit`, `PostToolBatch`, `Stop`, `TeammateIdle`, `TaskCreated`, `TaskCompleted`, `WorktreeCreate`, `WorktreeRemove`, `CwdChanged` and `MessageDisplay` do not support matchers in Claude Code. A matcher is the filter that other events, such as `PreToolUse`, use to narrow when a hook runs. A hook attached to any of these ten events always fires on every occurrence of the event.